**Skipped calls still need answers**

Typing and pressing Enter make no sense once the click before them has failed, so an application running Claude's browser use tool (`browser_toolset_20260801`) leaves them unexecuted. It still returns a result for each. The click's result describes the failure in the application's own words, while both later results are flagged as errors and carry a fixed sentence, set here in Python:

```python
result["content"] = "Not executed: an earlier action in this turn failed."
result["is_error"] = True
```

This behavior is the halt rule for batch actions, meaning turns with several calls.